**Q: Our organization is on custom rate limits for the Claude API. If a script goes into a loop overnight or a key leaks, what stops the usage from running away?**

Two kinds of limits, which you set in the Claude Console. For Claude API organizations with custom rate limits, Anthropic advises setting:

1. Spend limits, on the Billing page at platform.claude.com/settings/billing.
2. Workspace rate limits, on the Rate limits page at platform.claude.com/usage/limits.

Both serve as a safeguard in the situations that you describe, namely unexpected usage caused by a leaked key or an errant script. This guidance is specific to custom rate limit organizations; those with standard rate limits are advised to configure auto-reload on the Billing page.